`tools`, `system`, `messages`: this is the sequence in which Claude prompt caching assembles a cache prefix, meaning the leading part of a Messages API request that can be reused. The three levels form a hierarchy. The `system` level builds on `tools`, and the `messages` level builds on both `tools` and `system`. A `cache_control` breakpoint placed inside `messages` therefore ends a prefix that also takes in the tool definitions and the system content before it.